**Walking through every stored file in Ruby**

Counting or inspecting all files stored with the Claude Files API means continuing past the first page of a listing. The Anthropic Ruby SDK (1.64.0 or later, where the Files API is out of beta) handles the page boundaries during iteration:

```ruby
count = 0
client.files.list.auto_paging_each { |_file| count += 1 }
puts count
```

The block runs once per listed file, whichever page it appears on. The method responsible is `auto_paging_each`, used on the result of `client.files.list`.